Wording can shorten some of the wait in a Claude API application and leave other parts of it unchanged. Once model and effort are no longer open questions, the useful first move is to sort out which is which in the code at hand, before any wordings are tested with `/claude-api hillclimb`. That analysis rests on the Output tokens lever of `/claude-api latency-optimize`, one of the types of change that the workflow considers for reducing the time a task takes.